**Q: I assumed the Claude Marketplace was purely a shopping site for customers. Is there anything in it for the companies on the other side?**

It is meant for both groups. In its September 23, 2026 announcement, Anthropic described two audiences for the Claude Marketplace. For customers, Anthropic says it provides a single destination to find the right tools and services for expanding how they use Claude. For builders and partners, Anthropic says it offers an easier way to reach teams using Claude. A company that builds tools, products or services for Claude customers can be listed there, so the same place where a team looks for a connector, an agent or a consultant is where the makers of those offerings get discovered.